A team whose Claude integration sits on Amazon Bedrock (bedrock-runtime) may want each new coding session to open by reading a feature checklist saved earlier. No move to Amazon Bedrock or to Claude Platform on AWS is needed for that, because the three platforms have equal support for the feature behind it. The feature is the memory tool, available on each through the Messages API for all models.